`workspace_user` is the implicit membership that a service account falls back to in the default workspace when its explicit membership row there is deleted through the Claude API. The account is not expelled from the default workspace; it ends up with this implicit membership in place of the explicit one. An administrator meets this result when calling the beta organization endpoint `DELETE /v1/organizations/workspaces/{workspace_id}/service_accounts/{service_account_id}` with the default workspace's ID, the operation known as Delete Service Account Workspace Member.